An agent definition in Managed Agents is the wrong place for an MCP server's token. A developer connecting an agent to the GitHub server at `https://api.githubcopilot.com/mcp/` declares that server on the agent without any authentication. The credential for the URL is kept separately and reaches the work at session creation, when the session attaches it. The object that holds such credentials is a vault, and a session can attach several. With the Claude PHP SDK, these are beta features under `$client->beta`.